**Q: Before I let an agent into our Webflow workspace, I'd like to know what limits it and whether I can see what it did. What controls are there?**

The Webflow listing on the Claude marketplace describes three controls for agents using Webflow MCP, the connection between Claude and Webflow. First, agents work inside the roles and permissions that the Webflow workspace already has. Second, they follow Agent Instructions, which you write to tell them how your site should be built. Third, every action is recorded in the site activity log, which is where you can see what an agent did. The listing introduces these points with the sentence "Control stays with you."